Keeping accessibility from becoming a separate, manual chore is the goal that one Claude marketplace listing sets out for its plugin. The approach it describes has the coding agent do three things in the loop: build the UI, test it, and remediate accessibility problems. The plugin that makes this claim is Deque's Axe Accessibility.